**A conversation about approving tool calls in Go**

Tomás and Wen were planning a Go bot on the Claude API that can restart staging servers. An operator has to confirm each restart.

"My default is the SDK's tool runner," Tomás said. "`BetaToolRunner` is in beta, but it runs the whole tool use loop for us."

"It's the preferred choice in general," Wen agreed. "There are exceptions, though: a tool call that needs a person's approval first, custom logging, and conditional execution. Those call for a manual loop, and our restart tool is the first case."

"What does manual mean in practice?"

"We define the tools with `ToolParam`. After each response we check `StopReason`, execute the requested tools in our own code, and feed `tool_result` blocks back to the model. Since we do the executing, we can ask the operator before anything runs."

Tomás thought of another project. "The deploy bot is already built on the runner, and it needs confirmations next month. Do we rewrite it?"

"No. Code that already uses the tool runner can gate approvals in the tool's handler, the Go function that does the tool's work."

"And if they just want to check what passes through?"

"Then they step the runner with `NextMessage()` or `All()` and read each message. If something needs to change, the runner's `Params` field is public, and they can adjust the next request through it."

They settled on a manual loop for the new restart bot and a handler-level check for the deploy bot.